An error-free response does not confirm that the old history was trimmed correctly after a summary. The Claude API can let through a request that holds both the summary and the original messages behind it. The price is content seen twice and, where the model has preserved thinking, invalid thinking from those messages onward. A client using on-demand compaction (beta `compact-2026-09-04`) therefore deletes every message it submitted for summarizing and keeps none of them after the `compaction` block.